**Q: How do workspace tags show up in the `anthropic_beta_workspace` data source? We were thinking of naming our tag keys things like `anthropic-team`.**

In the Anthropic Terraform provider's `anthropic_beta_workspace` data source, `tags` is a read-only Map of String holding the Workspace's user-defined tags as string key-value pairs. Your naming idea runs into a restriction: tag keys may not begin with `anthropic`, so `anthropic-team` isn't allowed. A key such as `team` avoids that prefix. You can read the map from the data source like this:

```hcl
data "anthropic_beta_workspace" "example" {
  workspace_id = var.workspace_id
}

output "workspace_tags" {
  value = data.anthropic_beta_workspace.example.tags
}
```